An operations lead at an insurance call center is promoting three agents to team lead. She wants an automation that copies an existing set of permissions in Zoom Contact Center, trims a few from the copy, and hands it to the three people.

Zoom's role APIs handle this under two classic OAuth scopes, listed in the Zoom plugin's `classic-scopes.md` file in the `anthropics/knowledge-work-plugins` repository. The scope `contact_center_role:write:admin` ("Manage your contact center role information") covers Create a role, Update a role, Delete a role, Duplicate a role, Assign a role, Unassign a role and Delete role privileges. The scope `contact_center_role:read:admin` ("View your contact center role information") covers Get a role, List roles and List users of a role. Her automation uses Duplicate a role, Delete role privileges and Assign a role under the write scope, and List users of a role under the read scope to check the result.